The how-to template in the `/kb-article` skill, from the customer-support plugin in Anthropic's knowledge-work-plugins repository, is meant for step-by-step instructions for accomplishing a task. It starts with a "How to [accomplish task]" title and an overview, then runs through Prerequisites, numbered Steps, Verify It Worked, Common Issues and Related Articles:

```
# How to [accomplish task]

[Overview — what this guide covers and when you'd use it]

## Prerequisites
- [What's needed before starting]

## Steps
### 1. [Action]
[Instruction with specific details]

### 2. [Action]
[Instruction]

## Verify It Worked
[How to confirm success]

## Common Issues
- [Issue]: [Fix]

## Related Articles
- [Links]
```